The "anything else" case handles leftover exposures on a Claude Enterprise research preview MCP tunnel whose page shows a **Beta token** or says "Use connect tokens for this tunnel." It covers whatever isn't the Beta token, a Tunnels API key, a cluster, a host, or an Owner's account. There are two possible routes. When one of the compromise cases applies, use the procedure for a compromised MCP tunnel. When none does, use the standard steps for a leaked token, which begin with an Owner revoking it.